Some literature reviews need papers from research databases other than PubMed. A researcher in that position, who may already have PubMed connected so that Claude can search it, has a way to widen the range: additional connectors, which link Claude to further research tools. To see which ones are available for the databases a review requires, the user checks the directory of connectors for Claude.